**Where a behaviour test goes after patching `resources/*` in anthropic-sdk-ruby**

After patching something under `resources/*` in anthropic-sdk-ruby, a contributor puts the behaviour test in a hand-written file, for example this one or its `beta/` counterpart:

```
test/anthropic/resources/messages/streaming_test.rb
```

CLAUDE.md, the contributor guide, explains why: checking shapes against the mock server is all that the generated resource tests do.